A request-validation 400 is what the Claude API returns when the target of a mid-conversation model switch rejects the request's `thinking` configuration. Its text names the field, and that sets it apart from a binding failure, where a replayed thinking block fails the preserved-thinking checks. The remedy leaves `messages` the same. What changes is the request shape: choose a `thinking` setting and message shapes that every model in the route accepts.